# Briefing: how matters are described, listed and kept apart in the AI Governance plugin

**Subject.** The matter-workspace skill of the `ai-governance-legal` plugin, in Anthropic's claude-for-legal repository, manages a separate folder for each client matter.

**How a matter is described.** Every matter has a `matter.md` file built from a template. At the top is a work-product header that varies by role, per the plugin config's `## Outputs`. The fields are Slug, Opened (a date), Status and Confidentiality, which is standard, heightened or clean-team. The body has sections for Parties, Matter type, Key facts of 2–5 sentences, Matter-specific overrides, Related matters and Notes on confidentiality.

**How matters are listed.** For `/ai-governance-legal:matter-workspace list`, the skill instructs Claude to go through `matters/*/matter.md` and take the status from each file's front-matter or first few lines. The output is a table headed Slug, Client, Matter type, Status, Opened and Active, with `*` marking the matter that is currently active. Matters found in `_archived/*`, if there are any, are shown separately under an "Archived" heading.

**How matters are kept apart.** The practice-level CLAUDE.md holds a `Cross-matter context:` flag whose default is `off`. According to the skill, while the flag is off, a skill working in matter A never reads files in `matters/B/` for any other B, and the setting exists to provide this confidentiality guarantee.

**What changes when the flag is on.** Setting it to `on` permits reading across matter folders only on an explicit request from the user, such as asking to compare positions on liability caps across the last five vendor matters. Without a request for a cross-matter view, a skill loads only the active matter by default.